"Delete by default" is the advice that the upkeep step (Step 5) of Anthropic's single-agent-loop-kit gives for trimming an agent's system prompt. The kit's reasoning is that when behaviour is off, the fix is rarely one more sentence in the system prompt. In its words, the fix "is usually a clearer skill or a better tool result." The advice appears under the heading "Shrink the system prompt" in `skill/steps/05-upkeep.md`.